**The `anthropic-workspace-id` header on Claude Platform on AWS**

`anthropic-workspace-id` is a request header that names the workspace. In the Claude Platform on AWS example for Create a Message Batch, its value comes from the shell variable `$ANTHROPIC_AWS_WORKSPACE_ID`:

```bash
-H "anthropic-workspace-id: $ANTHROPIC_AWS_WORKSPACE_ID"
```

The header sits next to the AWS SigV4 signing options in a POST to `https://aws-external-anthropic.$AWS_REGION.api.aws/v1/messages/batches`. In the general header list for the endpoint, `anthropic-workspace-id` is an optional string, and the example for `api.anthropic.com` omits it.